Some teams already operate a commerce agent and want to see how it differs from Claude for commerce, Anthropic's open-source reference for shopping and merchant agents. They need not scaffold a new one. The blueprint's Claude Code plugin can map the running agent, set it beside the reference for comparison, and convert whichever parts the team selects. This is the job of:

```
/review-commerce-agent
```